**Q: Our remote MCP server still uses the old HTTP+SSE transport. I figured we had until mid-2027 like the other deprecated stuff. Correct?**

You have less time than that. The HTTP+SSE transport was deprecated back in revision `2025-03-26` of the Model Context Protocol (MCP) specification, and its earliest removal is the first revision released on or after 2026-09-03. The 2027-07-28 date you are thinking of applies to Roots, Sampling, Logging and Dynamic Client Registration.

The migration path is the Streamable HTTP transport. An existing implementation like yours SHOULD migrate before the earliest removal, and new implementations SHOULD NOT adopt HTTP+SSE. Earliest removal means the transport becomes eligible to be removed. The Core Maintainers make the actual decision during release preparation, so it may happen later.